A product manager at a fitness app looks at her calendar and sees that meetings, status updates and ticket grooming leave almost no time to talk with users. Jess Yan, product manager for Claude Managed Agents, describes the same split in "Product development in the agentic era." She calls product management a mix of craft and alignment, and says that for most of her career her week went to alignment: meetings with cross-functional stakeholders and teammates, status reports, and ticket backlogs with her engineering team. Shipping impactful products often felt more transactional than generative to her. Her account of what changed is that with Claude she can pressure test ideas, automate workflows and get unstuck, and that she is finally spending real time with users and her team on the craft.